CMEK visibility comes from two records. For Anthropic's customer-managed encryption keys (CMEK), the Compliance API Activity Feed shows changes to your configuration, and key operations do not appear in it. Your cloud's audit log is the record that can capture every operation Anthropic performs with your key. Where that cloud logging has to be turned on, your CMEK setup page lists it as a prerequisite.